Optilogic's integration for Claude, listed in the Claude Marketplace, contains tools for files, folders and databases. The file tools are `list_files`, `read_file`, `copy_file`, `move_file`, `delete_file` and `share_file`. The folder tools are `delete_folder` and `share_folder`. Four database tools are included too: `create_database`, `list_databases`, `list_database_templates` and `rename_database`.